A design review at a fishing-charter booking site needs an honest estimate of how much quality a coding agent loses by delegating to a smaller model. On Claude Managed Agents, that design is an orchestrator with subagents, and Anthropic's October 2026 benchmark gives three readings for Claude Opus 5.5 at `medium` with Claude Haiku 5.5 subagents and a delegation prompt, each against Claude Opus 5.5 alone at `medium`.

As reported, it passed 4.2 percentage points fewer attempts. Some attempts were voided, meaning the evaluation could not confirm that its safety checks saw every step. With that configuration's affected part of the run made again, the gap was 3.6 points (1.0 to 6.3). With safety-stopped and voided attempts left out on both sides instead, it was 1.7 points (4.4 fewer to 1.1 more). The evaluation's own rules explain part of the loss, but not all of it.